A harness can rewrite earlier turns of Claude conversations without seeing an error, then begin failing, for example after its traffic moves to another organization or cloud account. One successful result was never a guarantee for the requests that follow it. The edits were there all along, and the preserved-thinking prefix check, which looks for changed history ahead of `thinking` blocks, can begin answering them with a 400. Either remove the edits from the harness or give `prefix_mismatch_behavior` an explicit value.